Crop-advisory software from a farming cooperative has a C# desktop tool and a Java server, both calling Claude. Each fills in its login settings from a form where unused fields stay blank, and the developer wants to know which settings clash under Claude API version `2026-10-21`.

A client holds one credential. In the C# SDK v13, the mutually exclusive settings are `ApiKey`, `AuthToken` and `ClientOptions.Credentials`. In the Java SDK v3, they are `apiKey`, `authToken` and `configurationProvider` on the `AnthropicOkHttpClient`, `AnthropicOkHttpClientAsync` and `AnthropicBackend` builders.

A `null` doesn't count as setting a credential in either SDK, and neither does an empty `Optional` in Java, so unused fields can map to those values. Order matters when swapping credentials in C# `ClientOptions` that you built yourself: set the old one to `null` first, for example `ApiKey` before assigning `AuthToken`. Otherwise the second assignment throws an `ArgumentException`.